`custom_planning` is the optional third parameter of `get_test_data`, the Claude Cookbook's Python helper for generating synthetic test cases for a prompt template. When it is set, the helper appends the supplied plan to the user turn and instructs Claude to follow it instead of writing a plan of its own. The string is expected to carry its `<planning></planning>` tags already, since the helper adds none.

```python
if custom_planning:
    synth_eval_prompt_ready += (
        "\n\nUse exactly this plan instead of writing your own <planning>:\n"
        + custom_planning
        + "\n\nThen output the <variables> block."
    )
```